Why would a self-hosted Claude Managed Agents server turn down a credential holding OAuth tokens? It does so when it has neither an encryption key nor a secret manager, one of which is needed for encrypted storage. The Kubernetes and Docker Compose installs both set the key. The credential in question, used for Model Context Protocol (MCP) servers with OAuth, is the `mcp_oauth` vault credential.